**`/ultraplan` and the default cloud environment in Claude Code**

`/ultraplan` and other remote-session features changed in Claude Code 2.1.101 (April 10, 2026) to auto-create a default cloud environment, so web setup was no longer required first. In the same release, plan mode hid its "Refine with Ultraplan" option whenever the user's organization or authentication setup couldn't reach Claude Code on the web.